**Walk me through one refused-then-retried Claude request in dollars, both the free-refusal and paid-refusal versions.**

Take Anthropic's worked example. Claude Opus 5.5 declines 20,000 uncached input tokens before any output, then Claude Opus 4.8 answers in 1,000 tokens. It assumes the input count is the same on both models. Prices are in USD.

| Charge | Refusal not billed | Refusal billed |
| --- | --- | --- |
| Refusal input | $0 | $0.08 |
| Retry input | $0.10 | $0.10 |
| Retry output | $0.025 | $0.025 |
| Total | $0.125 | $0.205 |

The retry costs $0.125 in both columns. Only the refusal's $0.08 differs, and it's what lifts the total to $0.205. For a before-output refusal, the category decides which column applies.